In a code review of a Claude Managed Agents (beta) client written in TypeScript, these lines should be flagged:

```ts
await sendMessage(sessionId, text);
const stream = await openStream(sessionId);
```

`sendMessage` sends the message while no connection is listening, and `openStream` opens the SSE connection too late for any events emitted in between. Those events never reach that stream. The fix is to await `openStream(sessionId)` first and call `sendMessage(sessionId, text)` second, which is the stream-first ordering.